Enterprise Frontier Safeguards (EFS) determines how a Claude Console organization linked to a parent organization gets the Compliance API. Accepting the EFS and Enterprise Data Controls terms turns the Compliance API on for an organization, and a linked Console organization that has accepted them skips the standard setup steps. Without EFS, a linked organization finds nothing to turn on in Claude Console. It asks whoever manages the parent organization to enable the Compliance API, or it contacts its account team.